Two products at the same accounting-software company are moving open chats to Claude Opus 5.6, one from Claude Sonnet 5.5 and the other from Claude Opus 4.8. Both contain an edited earlier message. Are they equally exposed?

They aren't. The prefix check on Claude Opus 5.6 verifies that the `system` prompt, `tools`, and messages before a returned thinking block haven't changed, and its reach depends on the starting model.

From Claude Opus 5.5, Claude Sonnet 5.5, or Claude Sonnet 5.6, the check also covers thinking blocks produced before the switch, so the first product's chats can fail right away.

From Claude Opus 5, 4.8, 4.7, 4.6, 4.5, 4.1, or Claude Sonnet 5, an edit can fail the check only if the conversation already holds blocks from a model with preserved thinking, such as Claude Opus 5.6. The second product's chats are affected only in that case.